Melissa Dunham, Senior Director of Information Technology at Jamf, described the aim of the company's Claude program in Anthropic's case study. "It's a completely different mindset we're trying to cultivate," she said. "It's not just 'go use a new tool.' It's thinking differently about how you work, and what your time is actually for." At the time of the case study, Jamf planned to close the year by asking each team a simple question: what did you free up, and what did you do with it?